Claude Max, Ultra, and Team plans each include monthly API credits. A subscriber to one of these three plans can claim the credits and use them to get started with the Claude API. Claiming them is an alternative to buying credits in the Claude Console, and it matters because the Claude API has no free tier and gives new accounts no free credits.